An active project in Claude Desktop on third-party (3P) can lose old results of its scheduled work even though people use the project regularly. Automatic deletion measures idleness for a scheduled task's run individually, so activity elsewhere in the project doesn't save it. Whether this happens depends on project chats. With project chats on, scheduled task runs are instead kept together with the other tasks of the project.